**Questions and answers about OracleDB in the Claude marketplace**

*Is there a Claude marketplace plugin for working with Oracle Databases?*
Yes. The marketplace on claude.com lists a plugin named OracleDB, which is meant for Oracle Databases and the data stored in them.

*What can someone do with it?*
According to its listing, a user of OracleDB can connect to Oracle Databases, run queries against them, and interact with those databases and their data.

*Does the plugin have any verification status?*
It does. OracleDB is marked "Anthropic verified" in the marketplace.

*Which database product does the description name?*
Oracle Databases are the only kind named. Someone whose data is kept in an Oracle Database is therefore looking at a plugin described for that system.

*Where is the listing?*
OracleDB appears among the marketplace's plugins, at https://claude.com/marketplace/plugins/oracledb.

*How many times has it been installed?*
The listing showed 460 installs for OracleDB at the time of writing.